**Deduplicating by event `id` on a workflow run thread (Python SDK)**

The event `id` lets a client merge a Claude Managed Agents (beta) thread's live stream with its event list. For a workflow run's thread, open the stream first, list second, and skip streamed events whose `id` was listed. Here `client`, `session` and `thread` already exist:

```python
with client.beta.sessions.threads.events.stream(
    thread.id,
    session_id=session.id,
) as stream:
    seen = set()
    for event in client.beta.sessions.threads.events.list(
        thread.id,
        session_id=session.id,
    ):
        seen.add(event.id)
        print(event.type)
    for event in stream:
        if event.id not in seen:
            print(event.type)
```

Streams replay nothing, and the list may be empty just after `session.thread_created`, so the order matters.